`--joint_germline` is an nf-core/sarek parameter for joint germline variant calling across a cohort of samples. It defaults to false, so joint calling happens only when the flag is added. The sarek 3.7.1 reference in the nextflow-development skill of Anthropic's Bio-Research plugin uses it alongside the `haplotypecaller` tool, which is GATK HaplotypeCaller:

```bash
--tools haplotypecaller --joint_germline
```